Marguerite, an administrator at a film production company, sees a control marked Passed on the Security posture page, while her scorecard script lists the same control as failing.

The script uses the Compliance API's security posture endpoint, `GET /v1/compliance/organizations/{organization_id}/security_posture`. Because of an attestation (a person's saved record about a control) that the endpoint does not return, a control can be rated `failed` there while the page shows Passed.

The `rating` field is the control's overall result and follows from `status`. `passed` includes a control with an accepted risk in effect, whether automatic or manual. `failed` means failed. `not_attested` marks a manual control, one only a person can check, with no attestation in effect. `descriptive` means not rated, which includes controls that do not apply or could not be read. More values can be added, and her script should read an unknown one as not passed.